Read "Model IDs and versioning" on Claude Platform to learn how Claude model IDs, aliases and pinned snapshots work. The page is located at https://platform.claude.com/docs/en/about-claude/models/model-ids-and-versions. A model ID is the string that identifies a model on a platform, such as `claude-fable-5` for Claude Fable 5 on the Claude API. For a developer unsure how such an ID relates to an alias or to a pinned snapshot, this is the page that covers all three.